An engineering lead is drafting automatic checks for her team's Claude Code projects. Some things, like leftover debug lines, only deserve a nudge. Others, like wiping a directory, must never go through. She needs to know how to express that difference.

In a hookify rule (hookify is a plugin in Anthropic's claude-plugins-official repository), the `action` field decides it. `warn` is the default: it shows a warning but allows the operation. `block` prevents the operation from executing (PreToolUse) or stops the session (Stop events). The hookify README advises `action: block` for dangerous operations and `action: warn`, or leaving the field out, for informational warnings.

So her deletion rule includes:

```markdown
pattern: rm\s+-rf
action: block
```

Her debug-code reminder can say `action: warn` or omit `action` entirely and get the same result.